**Turning support tickets into vectors in Python**

Support tickets stored as Python strings can be converted into embedding vectors by putting them in a list and handing that list to Voyage AI's `voyage-4` model. After `pip install -U voyageai` (0.3.7 or newer if the key comes from MongoDB Atlas), the code is short:

```python
import voyageai

vo = voyageai.Client()  # uses VOYAGE_API_KEY
tickets = ["The export button does nothing.", "My invoice shows the wrong plan."]
result = vo.embed(tickets, model="voyage-4", input_type="document")
```

The method doing the conversion is `embed()`, called on the client object. This example sets only the model and the input type, though the method accepts a few further arguments.